**Workers in my workflow run are going down the wrong path. How do I halt them?**

Tell the agent to stop the run. In Claude Managed Agents (beta), a workflow run is the background execution of a program that the session's agent wrote, and the way to stop the run's threads is to ask that agent to stop the run.

Then watch the session's event stream for `workflow_run.status_ended`. A run that the agent stopped reports `result` as `{"type": "stopped"}`. That value also appears when the session was archived, and those aren't necessarily the only causes. The server archives the run's threads by the end of the run, and it first stops any thread that's still running or waiting on your client.